**Q: My Claude script generator makes fun topics like surfing sound like lectures. What would a prompt for the fun stuff look like?**

Give those topics their own prompt through a routing workflow, which categorizes the topic first and then uses a prompt written for that category. Here is a sample for the Entertainment category of a video script tool:

```
Write a high-energy, culturally-relevant script about [TOPIC] using trendy language and engaging hooks that balance entertainment value with insider insights.
```

Your application replaces `[TOPIC]` with the user's input, such as surfing, before sending the prompt to Claude. It asks for energy, trendy language and hooks, which suit an entertainment script better than the definitions and structured explanations of an educational one.